MIP labels, short for Microsoft Purview sensitivity labels, are available to an organization's AI security server through Inference hooks file checks (beta, Claude Enterprise). Anthropic reads the labels of a covered claude.ai upload and includes them in the file frame, the request that goes to the server for a verdict. They are included even when **Send file content** is off, so a security team can check a file's labels without inspecting the full file.